**`x-mcp-header` and information disclosure**

`x-mcp-header` designates a tool parameter for mirroring into an HTTP header, and a value so designated becomes visible to network intermediaries such as load balancers, proxies and logging systems. SEP-2243, the Model Context Protocol (MCP) proposal created 2026-02-04 for the Streamable HTTP transport, gives server developers guidance in response. They SHOULD NOT mark sensitive parameters with the annotation, namely passwords, API keys, tokens and PII (personally identifiable information). They SHOULD also document which parameters are exposed as headers.